The example protocol metadata in Anthropic's clinical-trial-protocol skill (anthropics/healthcare on GitHub) takes `enrollment_target` from the sample size calculation's `adjusted_n_total`. Its `regulatory_pathway` is IDE (Investigational Device Exemption) or IND (Investigational New Drug):

```json
"enrollment_target": "[from sample size calculation: adjusted_n_total]",
"regulatory_pathway": "[IDE or IND]"
```

The notes label the protocol "DRAFT for planning purposes" and state that it requires biostatistician review, clinical expert review, IRB (Institutional Review Board) approval and FDA feedback.